**Q: I want my Claude API usage in a spreadsheet. Is there a ready-made approach for producing a CSV?**

The Claude Cookbook's Python function `export_usage_to_csv` does this. It queries the Admin API's `usage_report/messages` endpoint (Admin API key required) for 30 days by default, using `bucket_width: "1d"` and `"group_by[]": ["model", "service_tier", "workspace_id"]`. It follows pagination for up to 20 pages and builds one row per result in each daily bucket:

```python
rows.append({
    "date": bucket["starting_at"][:10],
    "model": result.get("model", ""),
    "service_tier": result.get("service_tier", ""),
    "workspace_id": result.get("workspace_id", ""),
    "uncached_input_tokens": result.get("uncached_input_tokens", 0),
    "output_tokens": result.get("output_tokens", 0),
    "cache_creation_tokens": (
        result.get("cache_creation", {}).get("ephemeral_1h_input_tokens", 0)
        + result.get("cache_creation", {}).get("ephemeral_5m_input_tokens", 0)
    ),
    "cache_read_tokens": result.get("cache_read_input_tokens", 0),
    "web_search_requests": result.get("server_tool_use", {}).get("web_search_requests", 0),
})
```

The rows are then written with `csv.DictWriter` to `usage_data.csv`, the default output file.